**Why an async tool loop can end early**

A loop that runs slow tools in the background through the Claude Messages API (an async tool loop, for models that support async tools) doesn't always reach Claude's final report. Certain responses cut it short, and the application needs code for those cases. The response's stop reason identifies what happened, with `max_tokens` and `refusal` among the values that end the loop early. A program might print `Claude stopped early: max_tokens` where the report was expected, which signals that the `max_tokens` setting in the loop should be higher on the next run.